**Get Cost By Dimension (Claude platform, beta organization Analytics API)**

Get Cost By Dimension is an endpoint of the beta organization Analytics API on the Claude platform. It is called with the HTTP GET method at this path:

```
GET /v1/organizations/analytics/cost
```

The response gives cost in USD across a date range, broken out by dimension. Its token counterpart is Get Token Usage By Dimension, at `/v1/organizations/analytics/usage`, which breaks out token usage instead of cost. Get Cost By Dimension is not marked Legacy.